A debugging tool for Python web apps shows a timeline of the files its agent opens, and the developer wants a caption above each step.

Progress updates (beta) suit this on supported models such as `claude-opus-5-6`. An update is a short note in its own `thinking` block, with its own signature. It sits right before the `tool_use` or `server_tool_use` block it introduces, after any reasoning block. With `display: "updates"` and the `thinking-display-updates-2026-08-18` beta, a typical content array holds an empty reasoning block, the update, and then the call:

```json
{
  "content": [
    { "type": "thinking", "thinking": "", "signature": "EqMBCkYICxIM..." },
    {
      "type": "thinking",
      "thinking": "Tokens in auth.py last an hour. Checking whether session.py refreshes them.",
      "signature": "Es8CCkYICxIM..."
    },
    {
      "type": "tool_use",
      "id": "toolu_01A09q90qw90lq917835lq9",
      "name": "read_file",
      "input": { "path": "session.py" }
    }
  ]
}
```

The timeline pairs the update's text with the tool call that follows it.